A job queue behind a running-club mileage tracker keeps retrying one member's session renewal with exponential backoff. Forty attempts later the answer is still `invalid_grant`. The member originally logged in with a Claude account.

Retrying can't help here. In signing in with Claude, a Beta Service whose behavior can change, `invalid_grant` on a refresh means that the refresh token has expired or is no longer valid. The app has to sign the person in again.

Retries with the same `refresh_token` belong to other outcomes: no response, a 429, or a 5xx, waiting at least as long as any `retry-after` header says. If the earlier request actually completed, that retry also returns `invalid_grant`, with the same remedy. In Python, using the tracker's own helper functions:

```python
if error == "invalid_grant":
    stop_retrying(member)
    send_to_sign_in(member)
```